**Q: I have about 600,000 words of archived reports. Will they fit in one prompt to Claude Opus 5.6?**

Probably not. Claude Opus 5.6 has a 1M-token context window, as do Claude Fable 5.2, Claude Sonnet 5.6 and Claude Haiku 5.5. On the current tokenizer, which was introduced with Claude Opus 4.7, 1M tokens is roughly 555k words or 2.5M Unicode characters, and your archive is larger than that. Switching among these four models won't help, since the window is the same size on each.

You may have seen larger estimates. Models before Claude Opus 4.7 fit about 750k words in 1M tokens, and 200k tokens is roughly 150k words by that ratio. For Opus 5.6, plan around the 555k figure.